**I've copied most of the Field monitor agent by hand and I'm missing the Notion connection. What exact lines declare it?**

Add one entry under `mcp_servers` in the frontmatter of `agent.md`. The Field monitor quickstart for Claude Managed Agents reaches Notion through an MCP server, declared with three fields:

```yaml
mcp_servers:
  - name: notion
    type: url
    url: https://mcp.notion.com/mcp
```

The `name` is `notion`, the `type` is `url`, and the `url` is Notion's MCP address, `https://mcp.notion.com/mcp`. The leading dash matters because `mcp_servers` is a list, here with a single item. The template also refers to this server in its `tools` list, through an entry with `type: mcp_toolset` and `mcp_server_name: notion`, so copy that entry too and keep the two names identical.